When an integration needs to see which Digital Signage playlists exist in Zoom Rooms, fetch one of them, read the content items in a playlist or list the rooms a playlist is published to, a single read scope applies. According to the granular OAuth scopes reference in the Zoom plugin from anthropics/knowledge-work-plugins, that scope is `zoom_rooms:read:digital_signage_library_playlists:admin`, or `zoom_rooms:read:digital_signage_library_playlists:master`.